`bot_notification` is a webhook event type of the Zoom Chatbot API. According to the Team Chat webhook events reference in the partner-built Zoom plugin, it fires in two situations: when a user messages the bot, and when a user triggers a command. It is the first of five common event types listed in that reference, which is kept in Anthropic's knowledge-work-plugins GitHub repository.